# Worked example: a quality score that only seems to climb

A team is running eval hill-climbing (`/claude-api hillclimb`) on a Claude-powered support assistant, with answer quality as the goal. Each round changes the app, reruns a fixed eval and records the result as a variant. Over several consecutive rounds the test score edges up a little each time.

**Checking the trend.** In the report, the score intervals of those rounds overlap. Drifting point estimates inside overlapping intervals most likely mean a plateau, so the next step is to categorize the remaining failures by root cause before editing the prompt content again.

**Sharpening the measurement.** The team wants a narrower interval on its best variant. More reps (repeated runs of the cases) are appended to that variant's `results.jsonl`, and more are appended to the baseline's so the comparison stays fair. Then the report is rebuilt with the full builder, whose path is relative to the skill's base directory:

```bash
node shared/evals/report/build-report.mjs .claude/hillclimb/<flow>/
```

The builder recomputes from the rows it finds, so no new round directory is created.

**Looking for another target.** Quality has leveled off. Among the guardrail metrics and performance fields not yet tried, latency has the most headroom. The proposal is a round with the analyzer, the subagent that reads failures, aimed at latency under the condition that the quality gains hold. The user set the goal and might consider it finished, so the question goes to them first.

**Handling the budget.** The budget is nearly spent, but it serves as a guide. An obvious idea is still untried, which is grounds for saying so and offering an extension. Had no metric shown obvious room, stopping would have been the right call.